"Ticket to pull request" is one of the capabilities that the Claude Marketplace listing names for Cosmos by Harness, a software factory platform powered by Claude. A user starts it in either of two ways: by assigning a ticket or by reporting a bug. Agents then plan the change, write both the code and the tests, and open a pull request.